**I've only got a rough feature idea so far, nothing written up. Can Claude's Product Management plugin turn that into a proper requirements doc, or do I need a draft first?**

A feature idea is enough to start. The Product Management plugin in the Claude marketplace includes the `/write-spec` command, which generates a structured PRD (product requirements document) from either a problem statement or a feature idea. The PRD that `/write-spec` produces comes complete with three elements: user stories, requirements prioritization, and success metrics. A product manager can therefore begin from a description of the problem to be solved or from the feature they have in mind, and both are accepted starting points for the command.